**Q: What's the least expensive way to check whether a latency change on a Claude API workload did anything?**

That depends on what the change touches. There are four routes, and you pick the cheapest one that can see it:

| Change | Route |
|---|---|
| Anything that alters what the model sees or writes across a task | The whole eval |
| Caching, a shorter prompt or a per-call setting | One request shape, with a timing probe |
| A change acting on the shape of traffic | The logs |
| A limit | A count on recorded runs |

One caution applies to the single-request route: a timing says nothing about answer quality, so a change timed that way still has to meet the project's eval before anyone calls it a win.